"Retrieval Augmented Generation", abbreviated RAG, is a section of the Claude Academy course Claude with Amazon Bedrock. After an introductory lesson, it presents Text chunking strategies, Text embeddings, The full RAG flow, Implementing the RAG flow, BM25 lexical search, A multi-search RAG pipeline, Reranking results and Contextual retrieval. The section comes after Tool use and ends with its own quiz.